Monday to Monday of the last full week is the default window when a sales manager requests a Common Room activity report without naming a period, on the reasoning that managers think in weeks. Windows cannot exceed one year. A rolling window is written as a `range` like `P7D` or `P30D`, while a calendar period takes `start`/`end`, end exclusive, each carrying the zone's offset, which may not match if daylight saving changes in between. The user's zone goes in `time.timeZone`. These time rules come from the manager-report skill in the Common Room plugin.